A config file changed unexpectedly, and a DevOps manager searches the audit trail for a bot account belonging to Claude Code. She finds none and concludes that the tool's actions aren't being recorded.

They are recorded under a person. In a Claude Code session that a developer starts, OpenTelemetry events attribute MCP tool calls, Bash commands, and file edits to that developer through the identity attributes on each event, such as `user.email` when the developer is signed in with a Claude account. Claude Code doesn't act under a separate service account in those sessions, so she should look for the edit among events carrying her engineers' identities.

Claude Tag channel sessions work differently. There, Claude acts as the organization's shared identity, and `user.account_uuid` doesn't identify people. If the change came from such a session, she shouldn't expect that attribute to name an individual developer.